Devon owns a small bakery and is puzzled by a profit summary showing zero expenses and a 100% margin, although the same report lists plenty of flour, rent and wage costs.

The report-builder skill in Anthropic's small-business plugin warns about this QuickBooks trap. According to the skill, three fields in the summary of the Profit and Loss report (the P&L) report 0 or 100% against real rows:

- `totalExpenses`
- `grossProfit`
- `grossProfitMargin`

The skill tells Claude never to take figures from those summary fields. Revenue, expenses and net income still come from the Profit and Loss report, but from its rows or from `monthlyBreakdown`. For Devon's report, the expense figure is read from the rows that hold his real costs, and the summary's zero is left unused.